Before publishing a schedule, a tech meetup's organizers have a bot fact-check talk abstracts. It uses Claude Fable 5.1 at `low` effort with a search tool, and it waves through claims about AI models it half knows without looking them up.

At `low` effort, Claude Fable 5.1 answers from memory more often than Claude Fable 5 does. A system prompt instruction helps by separating two things: recognizing a name and knowing its current state. It covers unfamiliar names, and also familiar ones from areas that shift within months, since partial knowledge makes a stale answer sound authoritative.

```text
When a query centers on a name you do not confidently recognize, or recognize from a fast-moving area like AI models and developer tools where the landscape shifts within months, the name itself is the thing to verify: search before answering, and include the name as the user wrote it in at least one query alongside any reformulations. This holds even when you have some background on it — partial background is exactly what makes an out-of-date answer sound authoritative, so familiarity is not a reason to skip the search.
```